**We deploy to several clouds. Where can a conversation receive a revised tool definition inline, and where can't it?**

Four platforms accept it under the `inline-tools-2026-09-15` beta: the Claude API, Claude Platform on AWS, Claude Models on Google Cloud (Anthropic managed) and Microsoft Foundry. On those, a `tool_addition` block whose `tool` is `{"type": "tool_definition", "definition": {...}}` replaces the earlier definition of that name from there on, except for the computer use and browser use tools during the beta. Watch the similar names: Bedrock Mantle and Vertex offer only `mid-conversation-tool-changes-2026-07-01`, which adds and removes tools by reference and cannot change a tool under the same name. The model matters too: Claude Opus 5.6 supports mid-conversation tool changes, and Claude Sonnet 5 does not.